Paying more per chart bought less accuracy among three solo, low-effort agents that Anthropic benchmarked on chart reading. The most expensive, Claude Opus 5 at $0.16 USD a chart, scored 49. Claude Fable 5.1 cost a cent less, $0.15 USD, and managed 62.5. The best score, 68.7, cost only about $0.03 USD a chart and belonged to Claude Opus 5.5 at `low` effort. The benchmark was Chartography on Claude Managed Agents, where repeated runs of one configuration varied by up to 10 points.